After a large annual user conference, a marketing operations specialist is left with several hundred registrant emails and company domains to qualify. She wonders how a list that long gets handled and how she'll know where the work stands.

The Common Room plugin's prospect skill addresses long inputs in List Mode, its procedure for qualifying a list the seller pastes or attaches. For large lists, it tells Claude to work in batches of 25 and report progress. The same number appears in the lookup of new companies, where one `ProspectorCompany` query holds up to 25 domains. Her several hundred rows are therefore handled 25 at a time, with Claude reporting how far it has got as it goes.